A `send_email` function handed to Claude has real consequences the moment it runs, as does a function that changes a database or performs a financial transaction. Validate the inputs of such tools and require a person's approval before any destructive operation, preferably in a manual loop. These safeguards matter because one Claude SDK helper executes tool functions automatically whenever Claude asks for them: the tool runner, which is in beta.